An engineer inherits a support ticket router with two older models in its configuration, Claude Opus 4.5 and Claude Sonnet 4.5. Both code paths write the first words of Claude's reply in advance. She assumes that upgrading means swapping model names.

Status comes first. On Anthropic-operated platforms, Claude Opus 4.5 is deprecated and Claude Sonnet 4.5 is retired, and all requests to a retired model fail. Partner-operated platforms set their own retirement schedules, so the status may differ there.

The upgrade also takes more than a rename. Her router uses a prefill, an `assistant` message placed last in `messages` for Claude to continue. The recommended replacements for Claude Opus 4.5 and Claude Sonnet 4.5 don't accept one. In the Claude Messages API requests for the new models, she has to end `messages` with a `user` message and get the format another way, such as a system prompt instruction.